**Annotated session log: Claude fixes a script and delivers its output**

The log below condenses a Claude API request to `claude-opus-5-6` with the `code_execution_20250825` tool, which runs file operations and Bash commands in a sandboxed container.

**Call 1: `text_editor_code_execution`, command `create`.** The input gives `path` as `/tmp/make_report.py` and the script as `file_text`. The result shows `is_file_update` as false, meaning no file existed at that path.

**Call 2: command `view`.** Apart from the command, the input is just `path`. Back come `file_type`, the text in `content`, and three counters: `num_lines`, `start_line` and `total_lines`.

**Call 3: command `str_replace`.** In the file at `path`, `old_str` is swapped for `new_str`:

```json
{
  "type": "text_editor_code_execution_str_replace_result",
  "old_start": 2,
  "old_lines": 1,
  "new_start": 2,
  "new_lines": 1,
  "lines": ["-year = 2023", "+year = 2024"]
}
```

The four numbers place the change at line 2, one line out and one line in. In `lines`, `-` marks what was removed and `+` what was added.

**Call 4: `bash_code_execution`.**

```bash
python /tmp/make_report.py && cp /tmp/report.pdf "$OUTPUT_DIR/" && ls "$OUTPUT_DIR"
```

`$OUTPUT_DIR` is the directory whose top-level files are returned as `file_id` entries in the result's `content` list. The tool description tells Claude to copy shared files there, but that list is not delivered to Claude. The developer's prompt therefore asked for the trailing `ls`, whose output confirms that `report.pdf` was captured.

**What did not come back.** The script sits in `/tmp`, so no `file_id` exists for it. It is still in the container. A follow-up request that reuses the container can ask Claude to copy `make_report.py` into `$OUTPUT_DIR`.